The Intuit QuickBooks plugin for Claude also addresses people who are new to QuickBooks. According to its Claude marketplace listing, such a user can create their company right in Claude and connect their bank to get started. The plugin's stated purpose is doing QuickBooks Online bookkeeping in Claude.